**Origin of the `openai/ui` key and what Claude needs with it**

The `openai/ui` key comes from the OpenAI MCP extensions, and Claude reads it to find MCP App entry points, which let people open an app from the Artifacts page. A tool may already declare this key for a different host. In that case, check that its `_meta` also contains `ui.resourceUri`, because Claude needs that field. A tool ready for Claude has both:

```json
"_meta": {
  "ui": { "resourceUri": "ui://example/home" },
  "openai/ui": { "entrypoints": [{ "type": "global" }] }
}
```